An administrator who wants Claude Code telemetry off across a whole organization doesn't have to ask every developer to edit a shell configuration. Managed settings, the settings deployed centrally to developers' machines, have an `env` block, and the variable to deliver there is `DISABLE_TELEMETRY`:

```json
{ "env": { "DISABLE_TELEMETRY": "1" } }
```

Sending it from server-managed settings alone leaves a gap, because sessions that skip those settings can go on sending telemetry. Closing the gap means shipping the same variable by MDM or in a managed settings file as well.